**Personal or project: where a skill folder goes**

Whether a skill is personal or belongs to a project decides which directory its folder is placed in. For a project, the location is:

```
.claude/skills/
```

For personal use, the path starts with a tilde instead:

```
~/.claude/skills/
```

Putting the folder, with its SKILL.md instruction file and any scripts or reference files, into one of those two directories is the install step for an Agent Skill in Claude Code.